**`session.usage`: contents, location and timing**

`session.usage` is a Claude Managed Agents (beta) event holding a cumulative snapshot of a session's consumption. It contains token totals, `list_cost`, `active_seconds` and `server_tool_use` request counts (`serverToolUse` in Java and PHP, `ServerToolUse` in C# and Go), plus `budget` when the session has one. Clients find it in both the events list and the session stream. The session emits one immediately before going idle, whatever the stop reason, and `budget_reached` is no exception.